For `anthropic` 1.x, the Claude API's Python SDK, the oldest supported interpreter is Python 3.10. An upgrade from 0.x therefore includes a check for any leftover Python 3.9 floor. Search manifests, CI config, `tox.ini`, `noxfile.py`, `.python-version` and `Dockerfile` for `requires-python`, `python_requires`, `python-version`, `py39` and `3.9` to find the places where an older version is still declared.